**What exactly can't a Workspace Limited Developer do in the Claude Console? I searched the Admin API for "limited" and didn't find the role either.**

The role has two groups of limits in the Claude Console interface. For Claude Managed Agents, a Workspace Limited Developer cannot open or start sessions, open memory stores, or manage deployments. On the Files page, they cannot download or delete files. They can still create and manage API keys and use the API, since the limits apply to the Console's interface only.

Your search came up empty because the Admin API uses a different word. There, the role's name is:

```
workspace_restricted_developer
```